`ant beta:organization:workspaces` is the `ant` CLI group for Claude Admin API workspaces, served at `/v1/organizations/workspaces`. It lists four commands: `create`, `list`, `update` and `archive`. The SDK side has one more. In Python spelling, `client.beta.organization.workspaces` lists `create`, `retrieve`, `list`, `update` and `archive`, which makes `retrieve` the method with no listed CLI counterpart for workspaces.

```bash
ant beta:organization:workspaces list --limit 10
```

On this list, `--limit` caps the results.